Five kinds of gap justify a follow-up question when a clinical trial protocol is being set up for a device or drug. Two concern the intervention itself: a description that is vague or short of technical detail, and absent key information on how it works. The other three concern its clinical use: an intended use that fits several scenarios, an unclear primary clinical objective, and ambiguity over patient population or disease stage. Anthropic lists these triggers for Claude in the Clinical Trial Initialization Skill of the anthropics/healthcare repository.